A sports broadcaster's intranet already messages producers once a manager rules on their request for more Claude Enterprise budget. The developer now has to record each ruling in the Spend Limits API, which is open to Claude Enterprise organizations only. Approving takes the increase request's ID plus the new cap as an `amount` string in minor units. Denying calls the deny endpoint with the same ID. In the Python SDK:

```python
client = anthropic.Anthropic()
requests_api = client.beta.organization.spend_limits.increase_requests

# To approve
requests_api.approve(
    "slir_01AbCdEfGhIjKlMnOpQrSt", amount="75000", suppress_notification=True
)

# Or, to deny instead
requests_api.deny("slir_01AbCdEfGhIjKlMnOpQrSt", suppress_notification=True)
```

`suppress_notification: true` is meant for cases like this one, where the organization's own system notifies the requester. Both calls need an Enterprise Admin API key with the `write:spend_limits` scope.